The lead of a small developer-tools team likes the idea of an agent that learns from comments, but she is uneasy about it changing its own behavior without anyone signing off.

In Warp's self-improving agent loop, a person stays in charge of that step. The loop has two skills, meaning files of instructions the agent looks up while working: an inner skill that does the task, and an outer improver skill that turns human feedback into proposed edits. The improver does not apply edits directly. It opens a pull request against the inner skill, and a human reviews, approves, and merges it. Once that PR is merged, the next run of the triage skill inherits the new knowledge. This last human step closes the loop and keeps a person in control of what actually changes.